**Q: Anything wrong with this Python for a cached Claude system prompt?**

```python
system = f"Session {session_id}. {BASE_PROMPT}"
if verbose:
    system += VERBOSE_RULES
if beta_user:
    system += BETA_RULES
```

Two things, and both fragment the prompt cache. The f-string puts a session ID into the system prompt, so each session gets its own prefix and users share nothing. A user ID has the same effect. The conditional sections add a second split, because every combination of flags is a distinct prefix. Two flags already allow four variants.

Claude prompt caching is a prefix match on exact bytes, so keep the system prompt frozen and deliver the ID and the flag-dependent text later in `messages`, after the last `cache_control` breakpoint.